**Can I attach our bucket now and leave Anthropic's human reviewers on for a while?**

No. Enterprise Frontier Safeguards (EFS, in beta) needs Anthropic Human Review off, and an Admin API attach fails with `human_review_on_with_external_storage` while it is on. Set `inference_data_privacy.human_review` to type `disabled` in the same request, as in this Python SDK call:

```python
client = anthropic.Anthropic()

workspace = client.beta.organization.workspaces.update(
    "wrkspc_01JwQvzr7rXLA5AGx3HKfFUJ",
    inference_data_privacy={
        "safeguards_storage": {
            "type": "external",
            "external_storage_id": "estrg_01SDCCSbTxrXDpWc1phhtcfK",
        },
        "human_review": {"type": "disabled"},
    },
    betas=["efs-2026-10-01"],
)
```

The first successful attach ties the bucket to your key's organization, which you should treat as permanent. Turning review off can take up to 2 hours, and Anthropic's review team might still review the workspace's data until then.